**A dedicated Claude Project for process mapping**

A Project in Claude that is dedicated to process mapping is the setup for keeping flowcharts current as a process evolves. After creating the Project, upload two kinds of material to its Project Knowledge: the process documents and the flowchart standards. With that in place, flowcharts can serve as living documentation that changes with the organization rather than as static snapshots.